"Extra inputs are not permitted" makes the developer of an astronomy-club Q&A bot suspect a typo. The bot runs on Claude Haiku 5.5, and she has just added a setting to keep edited conversations alive. The Claude API's 400 `invalid_request_error` ends in:

```text
block_binding: Extra inputs are not permitted
```

The spelling is fine. `thinking.block_binding`, which sets how a thinking block that fails the prefix check is handled, needs the `thinking-binding-controls-2026-08-01` beta header, and her request lacks it. The fixes for this error are to add the header, turn thinking on, or remove the field.

Her model adds a condition. On Claude Haiku 5.5 and Claude Sonnet 5.5, `block_binding` works only with adaptive thinking, so she sends the header together with:

```json
"thinking": {
  "type": "adaptive",
  "block_binding": {"prefix_mismatch_behavior": "drop_block"}
}
```